Retaining material is the purpose of the spaced-repetition flashcards that one Claude-powered education platform generates for students. For practice, the same platform writes questions with detailed explanations attached, and when a student answers, it gives feedback in real time. Anthropic's case study groups these three features under the study tools of StudyFetch's learning platform.